The table in Anthropic's "Skills explained" guide ends with a row naming what each Claude building block is best for. Skills are best for specialized expertise, and prompts for quick requests. Projects, workspaces with their own knowledge bases, are best for centralized context. Subagents are best for specialized tasks, and MCP, the Model Context Protocol, is best for data access.